Before a CRM record is updated or a client draft is written to an outside system, the workflow stops and waits for the advisor to say yes. That pause covers each write to a client system, and the approval has to be explicit. The requirement belongs to Claude for Financial Advisors, the Anthropic plugin that runs advisor skills in Claude Cowork.